The churn rate in Olivia's quarterly report for a streaming service moved sharply, though nothing changed in pricing or content. She remembers that her team recently updated what counts as an active subscriber.

That update may explain the move. The `/validate-data` skill, from the data plugin in Anthropic's knowledge-work-plugins repository, describes denominator shifting: the denominator, the number a rate is divided by, changes between periods, which makes the rates incomparable. The skill gives two examples. A conversion rate improves because "eligible" users are now counted differently, and a churn rate changes because the definition of "active" was updated.

To prevent it, the skill says to use consistent definitions across all compared periods and to note any definition changes. Olivia should compute both quarters with one definition of "active" and state in her report that the definition changed.